**Q: I'm running our firm's Claude pilot for the first time. How often should I be meeting with the pilot teams, and what am I listening for?**

Weekly. The adoption roadmap in Anthropic's guide "Claude for the legal industry" recommends scheduling weekly check-ins with pilot teams during Phase 2, the Pilot phase. Its reason is that edge cases get surfaced fast, and you want to hear about them while they are fresh. The roadmap gives two examples of the edge cases to listen for: citation hallucination and jurisdiction-specific variations. Weekly check-ins also appear among the Pilot actions in the roadmap's summary table, next to measuring against defined criteria.